**Q: How big is too big for an Excel workbook with Claude for M365?**

Measure the workbook in total used cells across all sheets, then compare it with these bands for Claude for M365 in Excel:

| Total used cells | Guidance |
| - | - |
| Under 1 million | Works well |
| 1 to 5 million | Higher risk, so narrow your requests |
| Over 5 million | Use at your own risk |

The risk in question is a session that ends with a step that never finished, the sign of an Office crash, force quit, or reload. These bands are directional guides based on what Claude for M365 usage shows, and the risk rises steadily without a sharp threshold.